**If I upload a photo of my dog and ask for a Slack GIF, will the photo itself end up in the animation?**

That depends on how you phrase the request. Anthropic's slack-gif-creator skill has no pre-built graphics of its own, but it tells Claude to load an uploaded image with PIL and work with it:

```python
from PIL import Image

uploaded = Image.open('file.png')
```

Claude is then meant to interpret from your request whether you want the picture used directly or only as inspiration. Wording like "animate this" or "split this into frames" points to direct use. Something like "make something like this" points to inspiration, where the photo serves as a reference for colors or style.